**`docs/backends.md` and backend methods in Claude Commerce Agents**

`docs/backends.md` is the backend guide in Anthropic's commerce-agents repository. It walks through identity and credentials, ordered flows, checkout, products with options, and figures your platform cannot supply. A backend method, which a deployment implements over its own systems, calls the business's service server-side using the credential the host holds for the session, and the model reads only the result. When a flow's steps must happen in a fixed order, the backend is what enforces that order.